**Q: Token count in TypeScript. Is it `count_tokens`? My editor says that method doesn't exist.**

The underscore spelling belongs to the HTTP path, not to the method. In the Anthropic TypeScript SDK the method name is camelCase: `client.messages.countTokens`. It sits directly on `client.messages`, next to `create`, and accepts a single object of request parameters.

```
client.messages.countTokens({ ...params }) -> MessageTokensCount
// POST /v1/messages/count_tokens
```

The call sends a POST to /v1/messages/count_tokens, and the value that comes back is typed `MessageTokensCount`. That is a different type from the `Message` that `client.messages.create` returns, so annotate your variable accordingly.